**`platform_workspace_inference_data_retention_enabled` and `platform_workspace_inference_data_retention_disabled`**

These two activity types in the Claude Compliance API feed (`GET /v1/compliance/activities`) track a workspace's zero data retention override. `platform_workspace_inference_data_retention_enabled` records that the override was enabled, and `platform_workspace_inference_data_retention_disabled` records that it was disabled. Both include a `workspace_id` string and an optional `previous_value`, which is a boolean or null. On the disabled activity, `previous_value` is described as the override state immediately before the change.